**Nothing is moving on screen. Is the agent stuck on me?**

*New to Claude Managed Agents. I'm connected through the ant CLI and the output went quiet. How can I tell whether it's busy or expecting something from me?*

Look at the status bar. The terminal view of `ant beta:sessions connect` (`ant` 1.32.0 or later) uses it to show one of three states: running, idle, or waiting for your approval. Only the last one means a tool call is waiting for you to allow or deny it.

For more context, read the transcript itself. It shows messages and tool calls live, and each tool call comes with its duration and its outcome, which tells you what the agent last did and how it went.